A researcher who maintains analysis software for a marine biology lab has two frustrations with his AI agent. It sometimes builds something other than what he meant, and their exchanges run long and wordy.

The Matt Pocock's Skills plugin, listed in the Claude marketplace, names both problems among its four core failure modes. It calls the first misalignment and the second verbosity.

For misalignment, the listing's remedy is grilling: a session that stress-tests a person's thinking and clarifies intent before building starts. The `/grill-me` skill applies this to a decision.

For verbosity, the remedy is to build domain language via CONTEXT.md and ADRs. The listing describes domain modeling as building a shared vocabulary, and the `/domain-modeling` skill refines project terminology. The researcher would therefore use grilling ahead of each build, and work on the project's vocabulary to address the wordiness.